**$100 a day for contractors, $500 a month for everyone**

Suppose each contractor should spend at most $100 per day through a Claude apps gateway. That amount is 10,000 cents, so the administrator sends `"10000"` with a `daily` period and an `rbac_group` scope naming the identity provider group:

```bash
curl -sS https://claude-gateway.internal.example.com/v1/organizations/spend_limits \
  -H "x-api-key: $GATEWAY_ADMIN_WRITE_KEY" \
  -H "Content-Type: application/json" \
  -d '{"scope": {"type": "rbac_group", "rbac_group_id": "contractors"}, "amount": "10000", "period": "daily"}'
```

A $500 monthly default for every developer comes from swapping in an `organization` scope:

```json
{"scope": {"type": "organization"}, "amount": "50000", "period": "monthly"}
```

Both bodies are posted to the gateway's spend limits admin API.